A bundle in Claude Tag (Claude in Slack) holds entries such as blocked domains and applies them to the places in its **Where it applies** list. To block a domain for one workspace or one channel, add the block to a bundle that applies only there. If another bundle allows the same host, Claude Tag's rules for allowed and blocked domains determine which entry wins.